Automatic ticket creation, along with retrieval of the change advisory board schedule and approval workflows, depends on having an ITSM tool connected. Links to implementation tasks and dependencies, plus milestone tracking, require a project tracker. Drafted stakeholder notifications and updates posted to team channels need a chat tool. Anthropic's `/change-request` skill, in the Operations plugin, refers to these three connectors with the placeholders `~~ITSM`, `~~project tracker` and `~~chat`.